An oversized MCP tool response has to shrink without breaking two guarantees: the pagination value `next_offset` should identify the first omitted item, and the JSON text should remain the same data as the result's `structuredContent`. Dropping whole items preserves both. For this reason Anthropic's mcp-builder skill, in its SDK v2 guide for Node/TypeScript servers, says never to truncate the text and to reduce the number of items instead whenever a response would exceed the tool's `CHARACTER_LIMIT`.